**My agent is a general-purpose helper, so I figured I'd enable web access just in case it's handy. Reasonable?**

For Claude Managed Agents, the guidance goes the other way. The agent toolset's `web_fetch` and `web_search` tools should have `enabled` set to true only when the job, as described, needs the web. A general-purpose or open-ended job keeps both off. If you are building the agent for someone else, tell them how to switch the tools on.

When a job does call for web search, turn it on in the toolset's `Configs`. With Anthropic's Go SDK, on the beta agent params, the entry is:

```go
{OfWebSearch: &anthropic.BetaManagedAgentsWebSearchToolConfigParams{Enabled: anthropic.Bool(true)}},
```

The matching variant for `web_fetch` is `OfWebFetch`.